`createHeaderBanner`, `createSectionHeader`, `createTable`, `createBulletList` and `createFooter` are the five component functions of the S&P Global tear-sheet skill in anthropics/financial-services. Each one builds a part of a company tear sheet in Word format, and all of them rely on the `docx` Node library, which the script loads first. Their signatures are:

```javascript
const docx = require("docx");

createHeaderBanner(companyName, leftFields, rightFields)
createSectionHeader(text)
createTable(headers, rows, options)
createBulletList(items, style)
createFooter(date)
```